When meeting events never reach your callbacks in a Zoom Meeting SDK Web app, three things are worth checking, according to the Zoom plugin's common-issues guide in anthropics/knowledge-work-plugins. First, confirm that `ZoomMtg.join()` has reached its `success` callback, since events fire only once the meeting is fully joined. Second, check that the event name is spelled correctly. Third, look at timing: a listener added either before or after init works provided the SDK is ready, and one registered too late stays silent. All three checks concern `ZoomMtg.inMeetingServiceListener`.

```javascript
// Register BEFORE or AFTER init, but make sure SDK is ready
ZoomMtg.inMeetingServiceListener('onUserJoin', callback);
```